# Decision record: receipt extraction moves from Claude Sonnet 4.5 to Claude Sonnet 5.6

**Context.** The service sends receipt photos and a 700-token instruction prompt through the Messages API, then answers follow-up questions over many turns. The team holds a Priority Tier commitment.

**Decision.** Adopt Claude Sonnet 5.6, and accept the consequences below.

**Consequences for cost and limits**

1. *Text.* A newer tokenizer turns the same text into about 30 percent more tokens, with the exact amount depending on content. Text that counted as 10,000 tokens becomes roughly 13,000. We will re-derive `max_tokens` and redo the cost estimate. Our C# worker spells the field `MaxTokens`, as the Go SDK does, while Java and PHP use `maxTokens`.
2. *Photos.* Each image may now reach 2,576 pixels on the long edge and 4,784 visual tokens, where the old limits were 1,568 pixels and 1,568 tokens. A 2,000×1,500 photo uses about 2.5 times the tokens it did.
3. *Long follow-ups.* Both the context window and the output limit are bigger. However, thinking from previous turns remains in context and is charged as input, so lengthy sessions can become more expensive.
4. *Caching.* Our instruction prompt fell under the 1,024-token minimum of Claude Sonnet 4.5. Claude Sonnet 5.6 caches prompts from 512 tokens up, so it becomes eligible.

**Consequence for correctness**

The code that rescales bounding boxes for line items assumes the 1,568 limits. Left that way, it can return misplaced boxes, and no error will signal the problem. It must use the higher limits before launch.

**Consequence for capacity**

Claude Sonnet 5.6 doesn't support Priority Tier. The capacity plan for this service will be written without counting on the commitment.